"Calling a change free or safe" is a failure mode in latency optimization on the Claude API. It happens when a change that adds no cost is treated as a change that cannot affect output. The phrase "adds no cost" describes dollars only, and the model's answers can still shift. A latency change counts as free or safe only after the project's eval, its test of answer quality, shows that quality held on that workload. The rule has no exemption for caching, streaming or limits, because every workload differs.